**How does Claude Tag authenticate to a service that wants a signed JWT instead of a static token?**

*Our CRM doesn't issue long-lived API keys. We have to sign a token with a private key and trade it for an access token. Can Claude Tag do that for us?*

Yes. Add a credential of type `oauth2_jwt_bearer` to your Bundle through the Claude Tag API, which is in beta and available to Claude Enterprise organizations only. Claude Tag signs a JSON Web Token (JWT) using RS256 and exchanges it for an access token, following the flow that RFC 7523 describes. It then places the resulting access token in the `Authorization` header of Claude's request. Any `Authorization` header that Claude sent on a matching request is removed. You supply the key and the claims, and Claude Tag performs both the signing and the exchange.